No database and no mapping table are needed to send an agent's reply back to the right Slack thread when the destination is stored on the agent session itself. Two keys in the session's `metadata`, `slack_channel` and `slack_thread_ts`, serve as the only routing state. This stateless design belongs to the bridge in Slack × Claude Managed Agents, a quickstart in Anthropic's anthropics/claude-quickstarts repository that links Slack mentions to agents Anthropic runs.